Requests for functional 3D printer parts can arrive in two forms: a person describes in words something like a hook, knob, adapter, holder, stand, spacer, box or bracket, or the person asks for an STL or 3MF file of one. Both cases are the stated use of `3d-print-designer`, a component that comes with the Claude marketplace plugin 3D Print Designer.